**Q: Does a self-hosted Claude Managed Agents server quietly drop web tools that it doesn't allow? I expected my agent to start without them, but creating the session fails.**

The server refuses the agent. On self-hosted Claude Managed Agents, the server's `web_tools` settings and the agent's web tools have to agree. While they conflict, two actions return a `400` error: saving the agent and starting a session with it.

You can resolve the conflict from either side. Edit the agent so that it fits the server's `web_tools` settings, or change those settings so that they permit what the agent asks for. To decide which change you need, read the end of the error message, because that part states the cause.